**Checking a host key with terminal `ssh` for Claude Desktop**

The `ssh` command, run in a terminal on your computer, shows what `ssh` itself says about a host key that Claude Desktop refused. On Windows, run it in PowerShell, because Desktop doesn't use the `ssh` in Git Bash or WSL. Read which machine the message names: the key can belong to a jump host, a machine between your computer and the remote one. After `ssh` accepts a key that you have checked, try the connection again in Desktop. If Desktop still refuses the key, get Desktop's logs.